# Undoing the change: what passes and what fails

Undoing is an alternative remedy for the Claude API's "bound to a different conversation" error when the offending change is recent. You put back what your code changed, and thinking blocks from before the change pass preserved thinking's prefix check again. Blocks that Claude produced since the change now fail. Either remove those or continue sending `thinking.block_binding.prefix_mismatch_behavior` as `"drop_block"`, which requires the beta header `thinking-binding-controls-2026-08-01`.